**A Claude Opus 4.8 advisor rejected by a Sonnet executor**

Claude Opus 4.8 can advise a `claude-sonnet-5` executor through the Claude API's advisor tool (beta), yet changing the top-level `model` to `claude-sonnet-5-5` turns that request into a 400. Opus 4.7, Opus 4.6, Sonnet 5 and Sonnet 4.6 advisors fail the same way. The eleven that work are `claude-sonnet-5-5`, `claude-sonnet-5-6`, `claude-opus-5`, `claude-opus-5-5`, `claude-opus-5-6`, `claude-fable-5`, `claude-fable-5-1`, `claude-fable-5-2`, `claude-mythos-5`, `claude-mythos-5-1` and `claude-mythos-5-2`. All of them return encrypted advice as `advisor_redacted_result`. Claude Sonnet 5.5 also refuses a forced `tool_choice`.